Regional launches that go live without rebuilding each site are the outcome one Claude Marketplace listing promises to teams entering new markets. The method it gives is to localize three things in a single workflow: design, translation, and SEO (search engine optimization). The product that provides this workflow is Webflow, a website platform powered by Claude.